An operations analyst is used to rescaling spreadsheet columns so that the worst entry becomes 0 and the best becomes 1, and she plans to do the same for a choice between two fixture designs whose lead times differ by very little. That approach is min-max normalization, and the trade-study-report skill in the Claude for Manufacturing plugin says not to use it with fewer than about four options. With so few options, it turns any difference, however small, into 0 against 1, and it can flip the ranking on the same data. Her near-tie on lead time would look like a complete win for one fixture. The skill's default for a measured criterion is instead ratio normalization: `best ÷ value` when lower is better, `value ÷ best` when higher is better.